**Q: I come back from trips to a pile of unread mail. Can Claude sort it, and can it also handle my manager's mailbox, which I open on her behalf?**

Claude for Outlook can sort your own unread inbox, but not your manager's. Its triage divides unread mail into three groups: what needs you, what Claude can handle, and what is noise.

Opening your manager's mailbox on her behalf is delegate access, and the add-in does not support mailboxes opened as a delegate. Shared mailboxes are unsupported as well. Claude for Outlook searches, triages, and moves mail only in your own mailbox. Triage also looks beyond the open email, so it needs a one-time approval to read your mailbox, which in some organizations only an administrator can give.